During a weekly meeting, Samuel takes minutes and loses the thread each time he hunts for a way to add a table, tag a coworker, or drop in a small picture symbol. In Claude Docs, three typed characters do these jobs. Typing / inserts a block, such as a table, code block, checklist, or date. Typing @ mentions a person, a date, a doc tab (one of the tabs within a doc), or another doc, so he can point to last week's minutes or name the owner of a task. Typing : inserts an emoji by name. A date can come from either / or @.